"One minute is probably padding; five seconds should do," says a comment in a design review at an event-ticketing company. The author wants the job that fetches Claude organization events by time range to end each range almost at the present moment.

With window polling on the Compliance API's Activity Feed, that change loses data without any error. If `created_at.lt`, the upper bound, sits too close to the present, activities that occurred in the window but aren't yet indexed are missing from the response. The next request moves `created_at.gte` past them, and no later window can recover them. The drop is silent and permanent.

The 1-minute queryability figure is the documented indexing lag, not a soft recommendation, so `created_at.lt` belongs at least 1 minute in the past. Security posture activities can take longer than 1 minute to become queryable. Overlapping windows or a reconciliation pass, with deduplication on `id`, guards against late arrivals.